Testing a log generator late at night, a site reliability engineer named Jonas leaves a bug in its loop, and the program Claude launched prints lines without end. He wonders whether anything besides a timeout will halt a command that floods its output.

Claude Code has a limit for this case: it stops a Bash command whose output passes 5 GB. This cutoff ends the command itself, which sets it apart from the smaller limits on what Claude gets to read. Those are roughly 30,000 characters inline by default for a valid result and roughly 10,000 for a failure, and the file saved for a long valid result is truncated past 64 MiB.

A job that legitimately prints more than 5 GB through the Bash tool would be stopped as well, so Jonas should keep such output below that size.